`az keyvault key create` behaves differently depending on the name you pass: if a key in the Azure Key Vault already has that name, the command adds a new version to it. A new key for Claude's customer-managed encryption keys (CMEK) therefore needs a name that no other key in the vault uses. This matters for an RSA key already serving CMEK. Don't add an AES version to it, because moving an existing key to AES isn't currently supported.